**I'd like my Bedrock agent to search the web. Can I turn that on through the `tools` argument in Terraform?**

Not on Amazon Bedrock. For the `anthropic_beta_bedrock_agent` resource in the Anthropic Terraform provider, `web_fetch` and `web_search` are both unsupported there, and a `configs` entry that names either one fails with a 400 error.

The `tools` argument itself is an optional list of the tool configurations available to the Claude Managed Agents agent. It holds up to 256 of them, and null is treated as an empty array. A simple configuration looks like this:

```terraform
tools = [{ agent_toolset_20260401 = {} }]
```

The same list is where `mcp_toolset` entries go, one of which must reference each server listed in `mcp_servers`.